**Q: I'm new to the Zoom Video SDK on Linux. Where do everyday features like chat, recording and screen sharing live?**

Each of those features has a helper class. The Linux API reference in the Zoom plugin for Claude maps them as follows:

- Audio controls: `IZoomVideoSDKAudioHelper`
- Video and camera controls: `IZoomVideoSDKVideoHelper`
- Screen sharing: `IZoomVideoSDKShareHelper`
- Chat messaging: `IZoomVideoSDKChatHelper`
- Cloud recording: `IZoomVideoSDKRecordingHelper`
- RTMP live streaming: `IZoomVideoSDKLiveStreamHelper`
- Live transcription: `IZoomVideoSDKLiveTranscriptionHelper`
- Phone dial-out: `IZoomVideoSDKPhoneHelper`

The descriptions carry some qualifiers worth keeping in mind. The recording helper is listed for cloud recording, the live stream helper for RTMP streaming, and the phone helper for dial-out.